**Q: I'd like to follow the MCP work on tool results. When does the Core Primitives group meet, and where do the proposals and chat happen?**

The Model Context Protocol (MCP) Core Primitives Working Group holds a Working Session every week. It lasts 60 minutes and is used for technical discussion and proposal review. Meetings appear on the MCP community calendar at https://meet.modelcontextprotocol.io/tag/core-primitives-wg. Proposals are developed in the GitHub repository `modelcontextprotocol/core-primitives-wg`, found at https://github.com/modelcontextprotocol/core-primitives-wg. For conversation, the group uses the Discord channel `#core-primitives-wg`.